**Getting `400` `bundle_on_call` on a Bundle update. I can read the Bundle fine. Why?**

You're trying to edit the on-call Bundle, the one that claude.ai attaches as part of an on-call setup. The Claude Tag API (beta, Claude Enterprise organizations only) treats it as readable but not editable: it shows up when you list Bundles, and you can retrieve it, yet a change to its contents comes back as `400` with `bundle_on_call`.

Contents here covers instructions, repositories, plugins, credentials, and domain entries. To change any of these on the on-call Bundle, have someone with the right role do it in claude.ai instead of through the API.